**Field guide: is this call a Data event or a Management event?**

CloudTrail puts every IAM action of Claude Platform on AWS (prefix `aws-external-anthropic`) into one of two classes. Data events are high-volume, data-plane operations, and Management events are control-plane operations. The HTTP method does not decide the class, as the following cases show.

**A `GET` that is a Data event.** Model lookups belong to the data plane: `ListModels` for `GET /v1/models` and `GetModel` for `GET /v1/models/{id}`.

**`GET` calls that are Management events.** Compliance reads are classified as Management. They are `ListComplianceActivities` (`GET /v1/compliance/activities`), `RevealAccountComplianceReviewCases` (the list at `GET /v1/compliance/review/cases` and each case at `GET /v1/compliance/review/cases/{id}`), `RevealAccountComplianceReviewNotices` (`GET /v1/compliance/review/notices`) and `RevealAccountComplianceReviewItem` (`GET /v1/compliance/review/items/{id}`). The review reads are named with `Reveal` where one might expect `Get` or `List`. The write `RespondToAccountComplianceReviewCase` (`POST /v1/compliance/review/cases/{id}/respond`) is a Management event too.

**Families that are Management throughout.** Two route groups under `/v1/organizations` illustrate this:

| Request | `external_keys` | `telemetry_destinations` |
| --- | --- | --- |
| `POST` | `RegisterKey` | `CreateAccountTelemetryDestination` |
| `GET` | `ListKeys` | `ListAccountTelemetryDestinations` |
| `GET /{id}` | `GetKey` | `GetAccountTelemetryDestination` |
| `POST /{id}` | `UpdateKey` | `UpdateAccountTelemetryDestination` |
| `DELETE /{id}` | `DisableKey` | `DeleteAccountTelemetryDestination` |
| `POST /{id}/test` | not listed | `TestAccountTelemetryDestination` |

External keys break the naming pattern of the right-hand column, because their create route uses `Register` and their delete route uses `Disable`. The telemetry destination actions in the table are account-scoped, so a workspace ARN has no effect on them and the policy statement uses `Resource: "*"`.